Does an application on Claude Opus 5.5 need to plan for twice the output when it requests structured JSON? That advice doesn't describe Claude 5.5 and earlier models, Claude Mythos Preview among them. Neither do two neighboring notes, one about stopping before the limit and one about output that the response doesn't return. All three were written for later models only, and they belong to the Claude API troubleshooting entry named "The JSON is cut off".